**A second profile pointed at the same organization**

Suppose a developer's OAuth app has already connected profile A, the developer's record for a customer, to that customer's Claude organization. Later the developer sends someone from the same company to approve for profile B, and the person picks the same organization. Inside a single Linked billing app (beta, Claude API), links are one to one, so neither an organization nor a user profile can have two partners. The approval is refused with `user_profile_already_linked`.